**Finding out later why a customer stopped refreshing**

An operator who sees repeated failures for one Linked billing customer can read the cause from the exception text. In Anthropic's Python sample for the Claude Platform OAuth beta, each call to `refresh_connection()` on a held connection raises `RefreshOnHoldError` with a message that starts like `Connection <connection_id> is on hold. Reason: lost.` The word `lost` is the default written ahead of every send, and `invalid_grant` replaces it if the first response carried that `error` value. The stored field behind the message is `hold_reason`.

```python
if tokens.on_hold:
    raise hold_error(connection_id, f"Reason: {tokens.hold_reason}.")
```